A developer testing a gardening advice agent has run dozens of trial conversations over two weeks. He assumed each record would vanish once the run ended, and he is now writing up for his team how long these records stick around.

The agent runs on Claude Managed Agents (beta, header `managed-agents-2026-04-01`), where sessions are stateful resources. A session's transcript persists until he deletes it, so clearing out the trial runs is a step he has to take himself.

His write-up should also state the zero data retention (ZDR) status correctly. Claude Managed Agents is not eligible for ZDR, with one exception: self-hosted Managed Agents under Legacy ZDR. The exception has two conditions, self-hosting and Legacy ZDR, so serving custom tools from a self-hosted sandbox worker meets only the first of them.